**True or false: four claims about streaming in the Claude API Go SDK**

**1. "Listing a tool in the runner's tool slice is enough to enable `EagerInputStreaming`."**
False. This concerns the streaming tool runner, a beta helper created by `client.Beta.Messages.NewToolRunnerStreaming`. Besides its place in the `[]anthropic.BetaTool` slice, the tool needs a second entry: a `BetaToolParam` in `params.Tools`, where `params` is the `BetaMessageNewParams` request. That entry sets the field and carries the tool's `Name()`, `Description()` and `InputSchema()`.

**2. "A handler may receive input that nobody has compared with the tool's schema."**
True. The handler is the code that executes the tool, and the beta runner performs no schema validation of the input. A tool with `EagerInputStreaming` set should therefore have a handler that inspects its input.

**3. "The stream from `client.Messages.NewStreaming` offers `GetFinalMessage()`."**
False. No such method exists on the Go stream. The complete response comes from declaring `message := anthropic.Message{}`, calling `message.Accumulate(stream.Current())` for each event, and then reading `message.Content`.

**4. "One type switch on the event reaches the text of a plain stream."**
False. The pattern has two levels, each opened by `AsAny()`, the method that lets a switch see the concrete type.

```go
switch eventVariant := event.AsAny().(type) {
case anthropic.ContentBlockDeltaEvent:
    switch deltaVariant := eventVariant.Delta.AsAny().(type) {
    case anthropic.TextDelta:
        fmt.Print(deltaVariant.Text)
    }
}
```

The first switch identifies the event as a content block delta. The second identifies its delta as an `anthropic.TextDelta`, whose `Text` field contains the chunk.